For a team that already runs on Google Cloud, existing access and billing can carry over to its use of Claude. Who may use the service is governed through Google Cloud IAM, the access control system, and charges go through Google Cloud Marketplace. Anthropic's offering that works this way is Claude Models on Google Cloud (Anthropic managed), a form of the Claude API that Anthropic itself operates.